Users who want to decide how much effort Claude spends on a response gained a way to do so alongside the release of Claude Opus 4.8. Anthropic added a control for this purpose in two products, claude.ai and Cowork, and placed it beside the model selector. No particular subscription tier is required, because the changelog says this effort control is offered on all plans.